**What Max subscribers on Opus 4.7 gained in April 2026**

People on a Max subscription who ran Claude Code with Claude Opus 4.7 gained access to auto mode when version 2.1.111 shipped on April 16, 2026. The announcement covered Max subscribers only while using that model. In the same update, Claude Code also dropped a launch requirement: `--enable-auto-mode`, the flag that auto mode had needed until then, was no longer required.